**Citation Source Tags Compared**

In the product-legal plugin of Anthropic's claude-for-legal repository, the `feature-risk-assessment` skill tells Claude to label each citation in two parts of the assessment, Regulatory landscape and Precedent, with a tag showing where it came from.

| Origin of the citation | Tag | Marked `verify`? |
|---|---|---|
| Retrieved from a legal research connector | `[Westlaw]`, `[CourtListener]`, `[regulator site]`, or the MCP tool name | No |
| Found by web search | `[web search — verify]` | Yes |
| Recalled from training data | `[model knowledge — verify]` | Yes |
| Supplied by the feature team | `[user provided]` | No |

The word `verify` sets the order of checking. According to the skill, citations that carry it have higher fabrication risk and should be checked first. For that reason Claude is told never to strip or collapse the tags, since the decisionmaker needs to see which citations to verify first.

A tag without `verify` does not exempt a citation from review. The skill's citation check covers each cited case, statute, regulation and enforcement action, and it states that these citations were generated by an AI model and have not been verified against a primary source. Before the document reaches a decisionmaker, each one should be run through a legal research tool such as Westlaw, CourtListener or the firm's research platform. The check has three parts: whether the citation is accurate, whether it is still good law, and what the current enforcement posture is. The skill regards an assessment resting on a fabricated enforcement action as worse than having no assessment.